# Briefing: Developability Claims in a Binder Gauntlet Dossier

**Subject.** Binder Gauntlet, a skill in Anthropic's life-sciences repository, designs de novo miniprotein binders and checks them computationally. Its reference file `references/honest-limits.md` gives four caveats on developability, the properties beyond binding that bear on whether a design can be produced and used.

**No validated test set exists.** The file states: "There is no validated computational developability gauntlet for de novo miniproteins". Antibody flag sets, namely TAP and clinical-stage assay panels, are calibrated on IgG antibodies and do not transfer. For that reason the dossier shows values against reference proteins for orientation, and it does not present them as pass/fail.

**Five properties need measurement.** Solubility, expression, aggregation, stability and protease resistance are measured properties. In the file's words, "the descriptors here flag risks and cannot clear them."

**Pharmacokinetics (PK) is left unpredicted.** At miniprotein scale, the file says, PK depends mainly on size and format, not on sequence. The dossier therefore offers no PK prediction beyond its format note.

**Immunogenicity is only partly computable.** The risk of provoking an immune response is divided into two groups:

- The computable component covers predicted T-cell epitope content and aggregation.
- The non-computable components are impurities, route, target biology and pre-existing antibodies.

The file names in vitro and clinical assessments as the decisive ones. Aggregation appears in two of these caveats: it contributes to the computable side of immunogenicity risk, and it is also a measured property that a descriptor cannot clear.